**Specific prompt instructions for code-based grading**

Specific output instructions in the prompt under evaluation help produce better results from a code grader, the program code that checks the format and syntax of Claude's output. Two example instructions follow. The first limits the response to the formats being graded, and the second excludes comments, commentary, and explanation.

```
* Respond only with Python, JSON, or a plain Regex
* Do not add any comments or commentary or explanation
```